**The `tool_result` block**

`tool_result` is the content block that carries a tool's output back to Claude in the Claude API. It is sent inside a user message. Its `tool_use_id` holds the id of the `tool_use` block (Claude's request to call the tool) that it answers, and its `content` holds the result. In this TypeScript, `block` is the `tool_use` block and `runTool` is your own function that executes the named tool:

```typescript
messages.push({
  role: "user",
  content: [
    { type: "tool_result", tool_use_id: block.id, content: runTool(block.name, block.input) },
  ],
});
```